**Reading the identity provider's instructions to pick an OAuth setting**

The vendor's own setup instructions indicate which OAuth setting a managed MCP server needs in Claude Desktop. If they never ask for an OAuth app, client, or integration to be created, begin with **Auto-register (dynamic client registration)**. If they do, and they have you copy a client ID, check whether the client is issued with a secret and whether a public or PKCE-only type is unavailable; when both hold, the secret is required too. Either way, a copied client ID points to **Bring your own client**.